The De Novo Research Track, Step 2A.3c in the research reference of Anthropic's clinical-trial-protocol skill (anthropics/healthcare repository), is meant for novel devices. It directs Claude to query the FDA De Novo Database by device type or by similar mechanism. From relevant De Novo grants Claude extracts the DEN number and device name, the Class I or Class II classification decision, any special controls imposed if the device is Class II, the clinical evidence required (study designs and sample sizes), and the rationale for the low-moderate risk determination.